Pull frequency sets how often a pull-based Claude ticket router asks the support ticket system for its latest tickets, which it then routes at pull time. The value can be wrong in either direction. When the frequency is too high, the router might make calls to the ticket system that were not needed. When it is too low, routing might be overly slow. The push-based approach works differently, since webhook events from the ticket system trigger the code there instead of a schedule.